Middleware registration on an Anthropic SDK client happens when the client is created, and several middleware are passed together at that point. With two middleware, `first` and `second`, the syntax is:

| Language | Registration |
|---|---|
| Python | `middleware=[first, second]` |
| TypeScript, Ruby | `middleware: [first, second]` |
| C# | `Handlers = [first, second]` |
| Go | `option.WithMiddleware(first, second)` |
| Java | `.addInterceptor(first).addInterceptor(second)` |
| PHP | `'middleware' => [$first, $second]` |
| Rust | `.middleware(first).middleware(second)` |